**Q: Taking over a workspace from another team lead. Can the Claude Admin API filter its key list down to the active ones, or must I filter client-side?**

The list call does the filtering. In the Python SDK, pass `status="active"` along with the workspace's `wrkspc_...` ID:

```python
client = anthropic.Anthropic()

api_keys = client.organization.api_keys.list(
    limit=10, status="active", workspace_id="wrkspc_01JwQvzr7rXLA5AGx3HKfFUJ"
)

for api_key in api_keys:
    print(f"{api_key.id}: {api_key.name} ({api_key.status})")
```

Each result has an `id`, a `name` and a `status`. The loop fetches more pages automatically, so `limit=10` is the page size.

This output has a blind spot. Keys scoped to the organization, which can work in several workspaces, are left out whenever a `workspace_id` filter is present. Run the call again without `workspace_id` to see them.